**Q: Can I search my Claude Code background sessions by what I asked them, or by what they came back with?**

Both searches exist in agent view, the research-preview screen opened with `claude agents`. Type a filter at the start of the dispatch input.

For what you asked, use `n:<text>`. It matches sessions whose name or first prompt contains the text, so `n:login` finds sessions with "login" in either place. `Ctrl+F` gets you to the same filter. The `n:` filter requires Claude Code v2.1.287 or later.

For what came back, use `o:<text>`, which matches text in a session's result; `o:merged` is an example. Typing `o:` with nothing after it lists every session that has reported a result.